A `chan_` ID identifies a claude.ai project in the new projects experience, as opposed to a classic project. Responses from the project tag endpoints, a beta feature that uses the header `ce-project-tags-2026-10-09`, return that ID in the `claude_project_id` field. Code that stores tag results by project should expect the `chan_` form in that field for projects of this kind.